**Case study: documenting a folder with claude-fable-5-2**

Suppose a developer enables the text editor tool on the Claude Messages API and asks claude-fable-5-2 to add docstrings to the code under `src/`. The Fable and Mythos models that support the tool are claude-fable-5-2, claude-fable-5-1, claude-fable-5, claude-mythos-5-2, claude-mythos-5-1, claude-mythos-5 and claude-mythos-preview.

Documentation generation is one of the tool's intended uses and covers docstrings, comments and README files. Test creation is another: the model writes unit tests from its analysis of the implementation. Both jobs begin with looking at the code, so a first response could contain this `tool_use` content block, the structure in which Claude states a command:

```json
{
  "type": "tool_use",
  "id": "toolu_02B19r91rw91mr917835mr9",
  "name": "str_replace_based_edit_tool",
  "input": {
    "command": "view",
    "path": "src/"
  }
}
```

The path points to a directory, so the developer's application lists what is inside. Had the path been a file such as `primes.py`, the same `view` command would have meant reading the file's contents. Either way, the application continues the conversation with a new `user` message and places the output in a `tool_result` content block.

Once claude-fable-5-2 has examined the code, it might ask for a change in one of two ways. A missing docstring fits `insert`, which adds text at a specific line number. An outdated docstring fits `str_replace`, which trades old text for new text. The application should be ready for both commands, since the model might choose either.